Can an agent hand a task to a helper that nobody on the development team created? In the Claude Managed Agents beta it can, if the agent uses the `multiagent_20261001` type and its defaults were left alone. Such an agent is allowed to define agents of its own and delegate work to them. The permission comes from two settings that are each on by default: `subagents`, and the `inline_agents` setting nested inside it.